`advisor_tool_result` blocks go back to the Claude Messages API untouched in later requests. They hold the guidance that an advisor model gave the executor model through the beta advisor tool, and the rule covers plaintext (`advisor_result`) and encrypted (`advisor_redacted_result`) advice alike. Your application has no decryption step; the server decrypts the advice for the executor. An encrypted block in the message history looks just as it did on arrival:

```json
{
  "type": "advisor_tool_result",
  "tool_use_id": "srvtoolu_abc123",
  "content": {
    "type": "advisor_redacted_result",
    "encrypted_content": "EqQBCkYIBRgCIiQ5ZjE0N2M2OC0yYWIxLTRkZTktYjA3ZC1hZTUyMzkxYjhkMmU..."
  }
}
```